A community college's enrollment officer is about to launch emails to prospective students. He needs to know which numbers to put in his report and how often to check them.

The output of the email-sequence skill in Anthropic's Marketing plugin includes a section on metrics to track. It starts with the primary conversion metric for the sequence. For each email, it lists open rate, CTR (click-through rate) and unsubscribe rate. For the sequence as a whole, it lists overall conversion rate, time to conversion and drop-off points.

The skill also tells Claude to recommend a review cadence, and its example is "Review performance weekly for the first month, then monthly". The officer could use the per-email figures to compare individual messages and the drop-off points to see where prospects stop responding, checking on the schedule that comes with his sequence.